The timetable and crew tools of a ferry operator all sit on ordinary private addresses, but its login server uses a publicly numbered address with an allowlist that keeps Anthropic out. A developer has routed the login server through the company's Claude Enterprise MCP tunnel and is checking whether the proxy may connect to it.

By default it may not: the tunnel proxy's allowed ranges are the RFC 1918 private ranges. For an OAuth authorization server outside them, add the narrowest range that covers it to `upstream.allowed_ips`. That key goes under `gateway.config` in the chart values, or in `config/mcp-proxy.yaml` on Docker Compose, with each dot read as a nested key.

The list replaces the default instead of extending it, and all routes share it. The developer therefore also lists the private ranges used by the timetable and crew MCP servers.